Event history in a Claude Managed Agents (beta) session retains any API key that was written into the system prompt or a user message. That persistence makes both places unsafe as a workaround for passing secrets to an agent. Two supported routes avoid it. A vault credential is stored by Anthropic and added after a request leaves the sandbox, and a custom tool lets your own orchestrator make the authenticated call.